**Oops. I linked our AWS account to Anthropic last week and clicked Customer use, but it's only our team's coding assistant. Where's the setting to flip it?**

You need Anthropic support for this. Once you answer **Internal use** or **Customer use** for an AWS account or a Google Cloud project in Anthropic's Verification Portal, you can't change the answer later on your own.

A coding assistant for your own team does fit **Internal use**, which covers assistants, coding help, or data analysis for you or your team. The correction can matter, because some access levels work only with **Internal use**. Contact Anthropic support and ask to have the account's use changed.